An internal-tools engineer at a publisher wants a chat alert whenever a skill gets an exception to its security check or loses one. The alert should say which version was affected and why an exception ended.

The `claude_skill_security_scan_override_updated` activity, returned by `GET /v1/compliance/activities` in the Claude API, supplies those details:

- `action` is "allowed", "revoked" or "unspecified".
- `revocation_reason` is "admin", "superseded" or "unspecified".
- `scan_id` identifies the scan.
- `skill_version` is the version the decision applies to, as the security scan reported it.

Optional fields include `allowed_at`, `allowed_by_user_id`, `scan`, `skill_name` (the skill's SKILL.md name) and `skill_id`. The alert code must tolerate a null `skill_id`, which occurs when the identifier could not be looked up. Skills that work as plugins are recorded under `claude_plugin_security_scan_override_updated` instead.